**Why 1000 is too small and 16000 too large for a thinking budget**

Take a Claude API request to an older Claude model with `max_tokens: 16000`. A thinking budget of 1000 falls under the minimum of 1024. A budget of 16000 breaks the other rule, because the budget has to stay strictly below `max_tokens`. A value such as 8000 satisfies both. Older models receive this number through `budget_tokens`, inside the field that enables extended thinking. Opus 4.6+ and Sonnet 4.6+ should use adaptive thinking instead.

```typescript
thinking: { type: "enabled", budget_tokens: 8000 },
```